**Getting server output on either platform**

How you see what a self-hosted Claude Managed Agents server logged depends on where it runs. From the directory that holds `docker-compose.yml`, one Docker Compose command shows the server log along with the log of the database migration:

```bash
docker compose logs migrate cma-server
```

On Kubernetes, the most recent output from every server comes from `kubectl -n cma-server logs -l anthropic.com/role=server --prefix --tail=20`. If the line that you want is older than that, ask for the full log by changing the last flag to `--tail=-1`.